Advisors who want to develop and analyze personalized, tax-aware scenarios for shifting a client's portfolio into a different investment strategy can find a connector for that work in the Claude marketplace on claude.com. One condition applies before anything else: the capability is offered only to those who are already 55ip clients. The connector appears in the marketplace under the name J.P. Morgan Asset Management (55ip).